Managing where Claude spans go and merely looking at that setup are separate permissions. The setup lives in OpenTelemetry destinations, each of which names an observability endpoint and how to authenticate with it. To look at them, you need the developer role in a Claude Console organization, or, on Claude Models on Google Cloud (Anthropic managed), the IAM role `roles/claude.user`, which views them with the API. To add or change one, you need the Console organization's admin role, or on Google Cloud `roles/claude.admin`, which also opens the Console.